# Troubleshooting: credential webhooks from a Managed Agents vault

In Claude Managed Agents, a vault holds credentials, and both have webhook events (beta, header `managed-agents-2026-04-01`). These are three situations that an endpoint can run into.

## `vault_credential.refresh_failed` arrived

**Cause.** A credential of type `mcp_oauth` could not be refreshed. The refresh token is invalid, or the OAuth server returned an irrecoverable error.

**Next step.** The delivery gives only the event `type` and the `id`. Issue a `GET` for the credential to see its current state. Webhooks omit the full object on purpose, so that deliveries are small and a retry never holds stale data.

## Many `vault_credential.archived` events arrived, though nobody touched those credentials

**Cause.** A credential is archived either directly or because its vault was archived. Archiving a vault emits `vault.archived` and then accounts for every underlying credential with its own `vault_credential.archived` event. Deletion follows the same pattern with `vault.deleted` and `vault_credential.deleted`.

**Next step.** Check whether the parent vault was archived or deleted before investigating the credentials one by one.

## The handler has nothing to fetch after a deletion

**Cause.** Following `vault.deleted` or `vault_credential.deleted`, the object no longer exists.

**Next step.** Skip the `GET` and act on the event alone.

For reference, the vault family also includes `vault.created` and `vault_credential.created`, which announce a new vault and a new credential. An endpoint receives only the event types that it is subscribed to, so a missing notice can also mean a missing subscription.